**Reserved connector names in cloud and Remote Control sessions**

A reserved name, such as `workspace`, makes Claude Code skip a connector. Cloud sessions and Remote Control sessions already did this at startup. Claude Code 2.1.354 (December 21, 2026) extended the check, so that those sessions also skipped a connector with a reserved name when the connector list updated. The way to use such a connector is to rename it.